**`autoCompactWindow` inside `modelSettings`**

`autoCompactWindow` can appear in a model's entry under Claude Code's `modelSettings` key, starting with v2.1.288. It accepts a token count of `100000` or more, or `"auto"` for the window tuned for that model. The `/autocompact` command saves its value here. For that model, the entry takes precedence over a top-level `autoCompactWindow` in the same settings file.

```json
{
  "modelSettings": {
    "claude-opus-5-5": {
      "autoCompactWindow": 100000
    }
  }
}
```